The evaluation for "Content policy enforcement with Claude", a content moderation cookbook in `capabilities/content_moderation` of the anthropics/claude-cookbooks GitHub repository, runs the cookbook's full moderation pipeline against labeled samples. It covers all three domains, and each domain keeps its samples in a file at `data/<domain>/samples.jsonl`. For every sample, the decision that the pipeline produces is compared to the expected label recorded for it. Content moderation here means checking content against a written policy and then deciding to publish it, reject it, or send it to a human reviewer.